Rosa, a grant writer, has months of conversations on claude.ai and a few local sessions that never appeared after her nonprofit moved Claude Desktop to the Enterprise Admin Console. She has been pasting old exchanges into new chats one at a time.

The import wizard in Claude Desktop fits this need: it lets users import their claude.ai conversations and any local sessions that the migration left out. An admin has to allow it first, because the setting is off by default. In the Enterprise Admin Console, the admin opens the **Capabilities** page under **Organization settings > Desktop 3P** and turns on the **Enable import** switch under **Claude.ai data import**. Rosa can then use the wizard to bring that work in herself.